**A group row with an id but no name**

A Claude Enterprise connector usage report grouped by `rbac_group_id` can contain a row with a `rbac_group_...` id and a null name. That happens when the RBAC group was deleted or when its name could not be resolved. The readable label in question is `rbac_group_name`, which the beta Get Connector Usage endpoint (`GET /v1/organizations/analytics/connectors`, `read:analytics` key) supplies when name resolution is available. Use it for display and key stored data on `rbac_group_id`, the stable identifier.